A developer maintaining a game studio's build-status agent reissued a server certificate last night using a different internal certificate authority. This morning, agent calls fail and the proxy log shows `tls handshake failed`.

On an MCP tunnel on Claude Platform (research preview), the proxy logs that message when Anthropic rejects its certificate during inner TLS, the encrypted connection from Anthropic to the proxy. Three things need verifying:

1. The server certificate has not expired.
2. The certificate's Subject Alternative Name matches `*.<tunnel-domain>`, where `<tunnel-domain>` is the tunnel's assigned domain.
3. The certificate authority (CA) that signed it is registered with Anthropic for this tunnel.

Since the studio changed authorities, the third check is the natural suspect: the CA that signed the new certificate has to be registered for this particular tunnel. The developer should still inspect the new certificate's expiry date and name, since either one could be the cause.